**Q: Zoom Marketplace won't let me enable my webhook endpoint because validation fails. My validation response returns plainToken, and that's all it needs, isn't it?**

It needs more than that. The response has to contain both `plainToken` and `encryptedToken`, so returning `plainToken` alone is incomplete.

The webhooks troubleshooting guide in the Zoom plugin, in the partner-built folder of Anthropic's knowledge-work-plugins repository, describes this symptom under "URL Validation Fails": you can't enable the webhook endpoint in Marketplace because validation fails. The fix it gives is to implement the `endpoint.url_validation` response correctly, with both tokens included. For more on this problem, the guide refers readers to a file named `verification.md`.